**I assumed I could walk through an environment's work items with `page=2`, `page=3` and so on. Is that how paging works here?**

It isn't a page number. The Claude API's beta List Work Items endpoint (`GET /v1/environments/{environment_id}/work`) paginates with cursors. Each response has a `next_page` field, which is either a string or null. That string is an opaque cursor, meaning you shouldn't parse or construct it; you hand it back unchanged in the optional `page` query parameter to get the following batch.

```bash
curl -G "https://api.anthropic.com/v1/environments/$ENVIRONMENT_ID/work" \
    --data-urlencode "page=$NEXT_PAGE" \
    -H 'anthropic-version: 2026-10-21' \
    -H 'anthropic-beta: managed-agents-2026-04-01' \
    -H "Authorization: Bearer <environment key>"
```

Here `$NEXT_PAGE` holds the `next_page` value from the previous response. Leave `page` off the first request, and authenticate with the environment key, not a Claude API key.